How does a loop with no tool runner learn that a browser action went wrong? With the beta browser toolset in the Anthropic SDKs, a driver member that raises `ToolError` produces an error result for Claude, and the run continues. The loop therefore inspects the returned block and keeps a boolean, which it sets back to false before handling each new turn's calls. The field it reads is `is_error`, through `bool(result.get("is_error"))` in Python or a strict comparison in TypeScript:

```typescript
let failed = false; // declared anew for each turn
const result = await browser.toolResult(call);
failed = result.is_error === true;
```